# How to Play a WAV File Through a Virtual Microphone in the Zoom Meeting SDK for Windows

These steps follow the "Send Raw Data" guide in the Zoom plugin (`partner-built/zoom-plugin` in the GitHub repository anthropics/knowledge-work-plugins), a Claude plugin for planning, building and debugging Zoom integrations. A virtual microphone is an object that supplies custom audio to a meeting as the participant's "microphone".

**Step 1: Check the audio format.** The guide requires PCM audio encoded as signed 16-bit little-endian samples. Five sample rates are listed: 8000, 16000, 32000, 44100 and 48000 Hz. The audio can be mono (1 channel) or stereo (2 channels).

**Step 2: Skip the file header.** The guide describes a WAV file as a 44-byte RIFF header followed by the audio data, which consists of 16-bit signed PCM samples. Only the samples are sent, so the playback code moves past the header first:

```cpp
// Skip WAV header (44 bytes for standard WAV)
file.seekg(44, std::ios::beg);
```

**Step 3: Create the audio object.** It is an instance of your own class implementing `IZoomSDKVirtualAudioMicEvent`; the guide's class is called `ZoomSDKVirtualAudioMic`.

**Step 4: Register it, then join.** Call `GetAudioRawdataHelper()` to obtain an `IZoomSDKAudioRawDataHelper*`, pass your object to `setExternalAudioSource`, and join the meeting afterward:

```cpp
ZoomSDKVirtualAudioMic* virtualMic = new ZoomSDKVirtualAudioMic("my_audio.wav");
IZoomSDKAudioRawDataHelper* audioHelper = GetAudioRawdataHelper();
audioHelper->setExternalAudioSource(virtualMic);
meetingService->Join(joinParam);
```

With this sequence, the audio that `virtualMic` sends serves as the participant's "microphone" in the meeting.